**Q: How do I flag a customer as eligible for Enterprise Frontier Safeguards without writing code? Any gotchas?**

Use the Claude Console as an Organization Admin. On the User profiles page (https://platform.claude.com/user-profiles), follow **Add user profile** for a new customer. For an existing profile, open it and turn on **EFS eligible**, where EFS stands for Enterprise Frontier Safeguards.

Watch the **Eligibility list version** control. The Console preselects the newest version of Anthropic's eligibility list, so if you matched the customer against an older version, pick that one yourself. Also, a customer who buys API access from you needs a profile created through the API, since the Console can't set `access_type`.